**Test plan: conversation storage and recovery for Claude Sonnet 5.5**

*Component under test:* a service that stores multi-turn Claude API conversations, returns thinking blocks on later turns, and recovers from the 400 error "The block is bound to a different conversation." The service offers two recovery modes.

**T1. History only grows.** After any turn, assert that previously stored messages are unchanged and that new ones are appended. An append-only history keeps new conversations from hitting the error.

**T2. Diagnostics are available.** For each stored thinking block, the service can reproduce the `system`, `tools` and earlier messages sent when the model produced it. Debugging consists of comparing those with the rejected request.

**T3. Drop mode, first retry.** The request includes the beta header `thinking-binding-controls-2026-08-01`, and its `thinking` value equals:

```json
{"type": "adaptive", "block_binding": {"prefix_mismatch_behavior": "drop_block"}}
```

The type must be `adaptive`, since Claude Sonnet 5.5, like Claude Haiku 5.5, supports `block_binding` with no other thinking type.

**T4. Drop mode persists.** Add three more turns and restart the service between them. Header and field are present on each request of that conversation.

**T5. Strip mode is complete.** Build a fixture in which the error names a block followed by another `thinking` block in the same message and a `redacted_thinking` block two messages later. All three are absent from the retry. An implementation that deletes just the named block fails this test.

**T6. Strip mode persists.** Reload the conversation from storage and send another turn. None of the removed blocks reappears.